Among free cost levers on the Claude API, meaning those that lower the bill without lowering output quality, batch processing ranks second for unattended agent work, behind prompt caching. It suits evaluation runs, backfills and scheduled jobs, and it takes 50% off every token in the request. Batch processing is not available for Managed Agents sessions.